# Lecture Notes: The Request and the Names in Claude Ticket Routing Code

**1. One request serves both functions.** Anthropic's ticket routing example calls the Messages API with the same model, token limit, effort and message list whether it is deployed or under evaluation. In the Python SDK, setup happens once, outside the classification function:

```python
client = anthropic.Anthropic()
DEFAULT_MODEL = "claude-haiku-5-5"
```

Inside the function, the call is:

```python
message = client.messages.create(
    model=DEFAULT_MODEL,
    max_tokens=2048,
    output_config={"effort": "low"},
    messages=[{"role": "user", "content": classification_prompt}],
)
```

The model is Claude Haiku 5.5. The effort level, `low`, goes inside `output_config`. The whole prompt, ticket text included, travels as one user turn.

**2. The interfaces differ.** An intent is the category that Claude assigns to a ticket. The deployed function accepts a ticket and gives back two values, the summary and the intent. The evaluation function accepts one more argument, the true label from a test case, and gives back four values:

```python
def classify_support_request(ticket_contents, actual_intent):
    # […] build the prompt, call Claude, parse, compare
    return summary, intent, correct, usage
```

A caller written for the deployed function unpacks two results and has to be updated before it can use this one.

**3. Names follow each language's style.** Students who compare the examples across SDKs will meet three spellings of each variable. Python writes `classification_prompt` for the prompt and `actual_intent` for the test label. TypeScript, C#, Go and Java write `classificationPrompt` and `actualIntent`. PHP adds its dollar sign, giving `$classificationPrompt` and `$actualIntent`.